**Q: I'm getting sparse matrix errors from scvi-tools. Can't I just always convert everything to a dense array and be done with it?**

Not always. The scvi-tools troubleshooting guide in Anthropic's bio-research plugin converts to dense only if the data is small enough, which it defines as `adata.n_obs * adata.n_vars < 1e8`. The guide attributes sparse matrix errors to an incompatible sparse format or to a dense array being expected. Its first option is converting `adata.X`, the data matrix of your AnnData object, to CSR with scipy, since it describes CSR as the most compatible format:

```python
from scipy.sparse import csr_matrix

# Convert to CSR format (most compatible)
if hasattr(adata.X, 'toarray'):
    adata.X = csr_matrix(adata.X)

# Or convert to dense if small enough
if adata.n_obs * adata.n_vars < 1e8:
    adata.X = adata.X.toarray()
```